A Claude message thread, requested with `thread` on `/v1/messages`, holds three things: the conversation, the system prompt and the tools. Anthropic keeps these in memory, encrypted under a server-managed key, and never writes them to durable storage. They are deleted no more than 1 hour after the thread's last use. Despite this handling, message threads are not eligible for zero data retention (Legacy ZDR or the beta EFS ZDR) or for HIPAA readiness.